Marguerite runs a small architecture studio's bookkeeping and has stopped with her cursor over a button labeled "Delete account." She only wants to get rid of the Claude account she made for herself. Because she started from her studio's workspace and both accounts share an email address, she fears the click will take the studio account too.

It won't. She is at the last step of "Start fresh," the way a Claude Team or Enterprise member closes a personal account without moving any work. After choosing between "Download your data" and "Delete your data," she confirms and clicks "Delete account." Her organization account isn't affected.

For the personal account, the click is final. It can't be undone, and that account's data will be deleted per Anthropic's data retention practices.